Mods, small TypeScript functions that change how Claude Code works, were built in response to developer requests, according to Anthropic. Developers had asked for more control over Claude Code without waiting for Anthropic to ship a feature. Hooks gave users some of that control, but hooks can't rewrite events, draw new UI, or replace features, and mods can. Before the October 1, 2026 launch, Anthropic shared the design for mods on GitHub to get feedback from developers.